Several agents working together start pausing for sign-off on steps that never needed it. With Claude Fable 5.2, this multi-agent setting is where Anthropic's early testing mostly found the problem. The cause is caution that builds up across sessions: memory, notes, and instruction files collect careful rules, and the model adheres to them closely. Remove the outdated instructions from the context, but keep your own confirmation for actions that are risky or cannot be undone.